# Worked example: sizing a trial with a binary endpoint

Suppose a protocol writer is using the clinical-trial-protocol skill from Anthropic's anthropics/healthcare repository and has reached Step 4, Protocol Operations and Statistics. The primary endpoint is treatment success rate at 6 months, which is binary because it is measured as a proportion. The writer expects 60% success in the control group and 75% in the treatment group, chooses a superiority design and leaves the optional parameters alone.

**Announcement.** The skill directs Claude to show a message before anything runs. It says that the calculation will find the required sample size per arm, adjust for expected dropout, generate detailed assumptions for the statistical section and save results to `waypoints/02_sample_size_calculation.json`.

**Command.** `--p1` takes the control proportion and `--p2` the treatment proportion. Since the writer customized nothing, alpha is 0.05, power is 0.80 and dropout is 0.15.

```bash
python scripts/sample_size_calculator.py \
  --type binary \
  --p1 0.60 \
  --p2 0.75 \
  --alpha 0.05 \
  --power 0.80 \
  --dropout 0.15 \
  --design superiority \
  --output waypoints/02_sample_size_calculation.json
```

The same three defaults would apply had the endpoint been continuous, and `--design` also accepts `noninferiority`.

**Report.** If the run succeeds, Claude is told to display "Sample Size Calculation Complete" with four lines: the sample size per arm (n_per_arm), the unadjusted total (n_total), the total adjusted for dropout (adjusted_n_total), and the final enrollment target. The last two lines carry the same number, because adjusted_n_total is the enrollment target. The message ends by telling the writer that the results will go into Section 9.2 (Sample Size Determination) of the protocol.

The skill's README cautions that generated protocols do not substitute for professional biostatistician review.